**Setting a thinking budget through a cloud provider**

Teams that reach Claude through AWS, Google Cloud or Microsoft can set a fixed thinking budget just as direct Claude API callers can. The status is stable on Amazon Bedrock, on its bedrock-runtime variant, on Claude Platform on AWS, on both the Anthropic managed and Google managed forms of Claude Models on Google Cloud, on Microsoft Foundry and on the Claude API itself. The feature in question is extended thinking, set with `budget_tokens`, which is deprecated and limited to its supported earlier models.